**PR Steward and a self-hosted default environment**

PR Steward can ordinarily use a Claude organization's default environment when no environment has been set for it, either organization-wide or for the repository. A self-hosted default needs an extra step. On the **Claude Ship** page, under **Where it runs**, select that self-hosted environment or a different one for PR Steward. Until a selection is made, pull requests can receive a comment saying that PR Steward, the service that pushes commits to address review feedback and failing checks, hasn't started.